The 100-route maximum of a Claude Enterprise MCP tunnel affects the whole stack when it is exceeded. Above 100, the stack's tunnel client is unable to connect, so none of its routes work, the long-standing ones included. Every route is part of the count, and that covers any route set up for an OAuth authorization server as well as those for MCP servers.